Claude's web search tool is used selectively. With it available, a model like Claude Opus 5.6 searches for recent events, news and announcements; current prices, rates, scores or statistics; details about organizations, people or products that might have changed; and anything it is explicitly asked to look up. It replies without searching for established facts, math, science fundamentals, coding concepts, creative writing, brainstorming, analysis of content already in the conversation, and conversational turns such as greetings.